**Measuring how often a skill fires**

Each time Priyanka rewords the description of her SQL-review skill, she opens Claude Code, types one sample request, and notes in a spreadsheet whether Claude used the skill. One prompt at a time tells her little about whether the new wording works for the many ways her analysts phrase things.

Claude Code's plugin evals replace that routine. To measure how often a plugin skill triggers across realistic prompts, she writes an eval case with a `tool_used: Skill` grader and runs it with:

```shell
claude plugin eval
```

She reruns it after each description change, so every rewording is measured across realistic prompts. This matters because a description that doesn't match how people ask is one of the causes of Claude never invoking a skill in response to a plain request.